**Finance approved $2,500 for one long Claude Managed Agents session. I put `"2500"` in the budget. Good to go?**

Not yet, because that value caps the session at $25. The `amount` in a session `budget` is a string counted in cents, so $2,500 is `"250000"`:

```json
"budget": {
  "type": "limit",
  "max_list_cost": { "amount": "250000", "currency": "USD" }
}
```

In Managed Agents (beta, header `managed-agents-2026-04-01`), this optional CreateSession field is a hard cap on the session's list-priced spend, and `USD` is the only currency. If the session already exists with `"2500"`, a session update can change or remove the budget. An update can never add one to a session that was created without it.